To slow down after a rejected Claude request, the author of a trivia-night question generator planned to read the response headers in C#, work out a delay and sleep before resending. He also wasn't sure whether the status code alone should decide on another attempt.

The Anthropic C# SDK makes both decisions itself, guided by two response headers. The first is `x-should-retry`, whose value is `true` or `false`. When a response includes it, the SDK follows it instead of the status code, so a status such as 429 or a 5xx error is not the final word. The second is `retry-after`, which tells the SDK how long to wait between attempts. Otherwise, the wait is a short exponential backoff. The trivia generator needs no header-parsing or sleep code for these retries, which happen up to two times by default.